**Q: I ran the litigation-legal outside counsel check-in with no options, and only some of my matters got drafts. How does it pick?**

With no flags, the oc-status skill in Anthropic's litigation-legal plugin (anthropics/claude-for-legal) applies a default filter to the matter log, `_log.yaml`. A matter has to pass three tests:

- `status != closed`, so closed matters are out.
- `outside_counsel.firm != null` AND `outside_counsel.lead != null`, meaning both the firm and the lead are recorded.
- Either its last update is more than 10 days old, which allows time for something to have happened, or it has a `next_deadline` within 21 days.

If a matter you expected is missing, compare its log entry against those conditions. The `--all` flag drafts for every active matter regardless of recency.